# Questions and answers on review rules for the Anthropic SDK for Rust

These answers follow REVIEW.md, the file in Anthropic's anthropic-sdk-rust repository that says which findings reviewers report as "Important".

**What if the API sends something the SDK version has never seen?**
Code that fails on an unknown enum member, union variant or field is Important.

**May SDK code tidy up a caller's request?**
No. Validating, reordering, defaulting or dropping part of a request the caller built is reported, as is copying onto the client any validation that the API does.

**Would a runtime check make the SDK more robust?**
That reason is rejected, along with "more idiomatic" and a clearer error for a value that would fail anyway. A new runtime check of an API response, including a model's tool input, is Important where the code could go on without it. The same holds for a new runtime type check of input that the caller's types cover.

**Which checks fall outside that rule?**
There are four: a null check on an optional value; a value deciding a security or permission question; a tool runner parsing a model's tool input into the tool's declared type; and reading into an error body that may not be an object where the read would otherwise throw, though the fields read still pass through as-is.

**How must hand-written public types be shaped?**
A public struct or enum that cannot gain a field or a variant is a finding. So is an option passed by position, and a caller-written trait method or closure that lacks a request or context type to grow in.

**Can another crate's type appear in the public API?**
It is reported when `CLAUDE.md`, a file in the repository, does not name it and no Cargo feature gates it.